The `disabled` value of `thinking.type` gets different treatment from different Claude models. Claude Opus 4.8 and Claude Opus 4.7 accept it, while Claude Fable 5, Claude Fable 5.1 and Claude Fable 5.2 answer it with a 400 from the Claude API. On those Fable models this field should not be sent:

```json
"thinking": {"type": "disabled"}
```

The fix for Fable 5, 5.1 and 5.2 is to leave the whole `thinking` parameter out of the request.